**My PHP handler counts every `agent.mcp_tool_result` as a successful tool call. A teammate says that's a bug when we use `wag` credentials. Is it?**

Your teammate is right. That event also carries failures. With workload authorization grants in Claude Managed Agents (beta, by request), a token problem can occur during a tool call: Anthropic can't get a valid access token, or the MCP server rejects the one it receives. The session then emits `agent.mcp_tool_result` with its error flag set.

In PHP the flag is `isError`, the same spelling Java uses. C# and Go call it `IsError`, and the API field is `is_error`. Check it before treating the result as tool output. To try the call again, send the session another message.